Two colleagues in a hospital's informatics office have different tasks. A nurse informaticist wants to pull one patient's records and notes from the hospital's Epic system and get organized findings. A software engineer beside her is building a new interface for health data.

The Claude for Healthcare plugin (GitHub repository anthropics/healthcare) has a separate skill for each. Both concern FHIR, a standard for exchanging health data. The fhir skill suits the nurse: it connects to a hospital's FHIR R4 server, pulls a patient's clinical data and notes, and extracts structured findings. The server can be Epic, Oracle Health/Cerner, MEDITECH, athenahealth, or any SMART-on-FHIR endpoint. The fhir-developer skill suits the engineer: it is a FHIR API development guide for building healthcare endpoints. The names are close, but fhir retrieves data and fhir-developer guides development.